The customer-inquiry-intake skill in the Claude for Manufacturing plugin requires every field extracted from a customer's request for quotation to cite its file and page. Its reasoning is that an estimator who cannot trace a number will re-derive all of them, leaving nobody better off. The skill also forbids averaging a quantity range or a set of price breaks. Setup amortizes across quantity, it explains, and that is the whole reason unit price drops with volume.